For significantly faster output token generation from a Managed Agents agent, the Claude API offers a fast mode at premium pricing. It depends on the model: pairing it with a model that lacks support gets the combination rejected when the agent is created. The mode is the `"fast"` value of `speed` in the agent's `model` configuration, and an agent that does not set it defaults to `"standard"`. Agents are created with the beta endpoint `POST /v1/agents` and the header `anthropic-beta: managed-agents-2026-04-01`.